**Testing timers and environment variables in a mod**

A Claude Code mod that sets a timer doesn't have to make its test sit through the delay. The test can control time by advancing a mock clock that stands behind the mod's `$.clock`; calling `mock.clock(on)` sets this up and returns the clock. Likewise, a mod that reads variables through `$.env.get` can be fed chosen values, such as `CI` set to `'true'`, by calling `mock.env(on, { CI: 'true' })`. Both helpers come from the test kit in `claude-code/testing`.